**Is there a tidy `match` statement for printing a fallback stream and its final author?**

Yes, four cases cover it. Here `stream` comes from the Python SDK's `client.beta.messages.create` with `stream=True`, `fallbacks="default"` and `betas=["server-side-fallback-2026-07-01"]`. Those last two enable server-side fallback, the Claude API beta that retries a refused request on another model.

```python
model = None
for event in stream:
    match event.type:
        case "message_start":
            model = event.message.model
        case "content_block_start":
            block = event.content_block
            if block.type == "fallback":
                model = block.to.model
        case "content_block_delta":
            delta = event.delta
            if delta.type == "text_delta":
                print(delta.text, end="", flush=True)
        case "message_delta":
            print(f"\n{model} {event.delta.stop_reason}")
```

The first case records the starting model, and the second replaces it at a handover. The third writes text as it arrives. The fourth reports the model with the stop reason; `refusal` there means no model answered, so discard the text.